**Q: If I run the doc-coauthoring skill in Claude Code, the reader test happens without me copying anything into another chat, right?**

Right. When sub-agents are available, as in Claude Code, Anthropic's doc-coauthoring skill (anthropics/skills repository) tells Claude to perform Reader Testing directly, without user involvement. Claude first generates 5-10 questions that readers would realistically ask when trying to discover the document. For each question it invokes a sub-agent, a fresh Claude instance with no context from the authoring conversation, and gives it just the document content and that question. The skill calls this instance Reader Claude. Claude then summarizes what Reader Claude got right or wrong on each question.